**Platform comparison: what switches on Access Transparency**

Access Transparency records access by Anthropic personnel to the data that it covers. For companies using Enterprise Frontier Safeguards (EFS, in beta), two properties are the same on each platform below: it turns on for one workspace at a time, and once it is on you can't turn it off. The actions that trigger it depend on where you use Claude.

| Action on a workspace | Claude Platform, or Claude Models on Google Cloud (Anthropic managed) | Claude Platform on AWS |
| --- | --- | --- |
| Turn on EFS | Triggers it | Triggers it |
| Attach a customer-managed key | Triggers it | Triggers it |
| Turn off Anthropic Human Review | Triggers it | Not a listed trigger |

The third row connects to the terms themselves. Setting up EFS requires the Organization Admin role in the Claude Console, and accepting the terms on Claude Platform enables an Organization Admin to turn off Anthropic Human Review. An admin who uses that ability on a Claude Platform workspace turns on Access Transparency for it permanently.

An exception covers companies that serve customers with EFS. By default EFS is for an organization's internal use only, and offering it to customers needs Anthropic's approval of the company. A company that does offer it gets different Access Transparency rules on any of these platforms, but only in the organization that carries its customers' traffic.

For a current picture of which organizations and workspaces already have Access Transparency, ask your Anthropic account team.